**Q: Setting up user profiles for Claude Models on Google Cloud (Anthropic managed). What do I authenticate with, and which endpoint or client do I use?**

Authenticate with Google Cloud credentials. An API key is not the method on this platform. User profiles, which attribute requests to your end customers, are created in your own organization on Claude Models on Google Cloud (Anthropic managed).

You have two routes for the calls:

- the latest version of the SDK client for Claude Models on Google Cloud (Anthropic managed)
- the organization-level base URL

No project or account needs linking beforehand, as long as this organization is the one creating the profiles. If some other organization created them, consult the guidance on requests that return a `400`.